**The `state` input of the Ruby `get_alerts` tool**

`state` is the only argument of `get_alerts`, a tool in the Ruby version of the Model Context Protocol (MCP) weather server tutorial. It is a required string that holds a two-letter US state code such as CA or NY, and `minLength: 2` with `maxLength: 2` fixes its length. The tool, written with the Ruby MCP SDK (the `mcp` gem, 1.6.0 or higher), declares it through `input_schema`:

```ruby
input_schema(
  properties: {
    state: {
      type: "string",
      minLength: 2,
      maxLength: 2,
      description: "Two-letter US state code (e.g. CA, NY)"
    }
  },
  required: ["state"]
)
```